**Why the Claude for Manufacturing quote checks the delivery date**

Anthropic's Claude for Manufacturing plugin includes a skill called quote-build for quoting make-to-order jobs. One of its reference files, `date-and-load.md`, concerns the delivery date on a quote. It argues that a quote with the right price and the wrong date is a bad quote, because the date is frequently the thing the customer actually cares about. It also puts a cost on the error: a plant that quotes a date the shop cannot hit loses the customer twice, first when the job arrives late and again when the customer remembers that at the next RFQ (request for quotation).

The file therefore tells Claude to read the plant's planning or schedule export and settle a single question: "given what is already committed, can this job be delivered by the requested date?"

Claude reaches the answer through five steps, taken in this order:

1. The work content that the new job adds.
2. What is already loaded on those work centres between now and the requested date.
3. Material lead time.
4. Outside processing lead time.
5. Whether the requested date survives all four of the earlier steps.

The check has a deliberate limit: it is not finite-capacity scheduling. What `date-and-load.md` asks for is a load check with its reasoning shown, which means the work this job adds, the work already committed on the same work centres, and the places where the job does not fit. A re-optimised shop calendar is out of scope. The plugin's `daily-production-report` skill holds the same boundary for its reschedule proposals, and for the same reason.